A wall-clock ceiling measures the total elapsed time of one test case in a Claude eval runner and ignores whether the response stream appears alive. That independence matters because a hung streaming connection can emit keepalives indefinitely, which defeats any timer based on inactivity. Only a hard limit on total case time reliably reclaims the slot. When the ceiling fires, the runner fails the case and records it as a timeout, not as a score of zero.